`BetaProjectTagValue` is the object returned by the Claude Admin API's Add Project Tag Value endpoint, in beta for eligible Claude Enterprise organizations. It represents one of a project tag key's listed values and has five fields. `type` is always `project_tag_value`. `value` holds the text. `project_tag_key_id` is the owning key's ID, prefixed `tkey_`. `created_at` is a datetime. `archived_at` is the RFC 3339 datetime at which the value was archived, or `null` while it is active.